Dmitri maintains an internal admin dashboard for a game studio. He is adding a panel that shows details of one person in the studio's Anthropic organization, and he has to name the data type in his code and tell his lead whether the call is a beta one.

The call he needs is Get User, `GET /v1/organizations/users/{user_id}`, which fetches an organization member by user ID. The Claude API reference files it under the beta organization endpoints, so that is where Dmitri looks it up, and beta is the status he reports to his lead.

Get User returns a `BetaOrganizationUser` object, the API's representation of a member of the organization. Dmitri can name his dashboard's type after `BetaOrganizationUser`, so that anyone reading the panel's code can match it to the object that the endpoint sends back.